`s3:PutObject` on `review-responses/*` lets a customer's user write responses to review cases in an Enterprise Frontier Safeguards (EFS) S3 bucket. It is needed on top of the permissions for reading review files, together with `kms:GenerateDataKey` and `kms:Decrypt` on the bucket's key. Each response must be stored under `review-responses/` using the bucket's default encryption. A response encrypted under another KMS key is unreadable to Anthropic.